**Who can set up GitLab for Claude Tag**

Creating Claude's GitLab user and making it a member of the right groups or projects calls for GitLab permission to do both; on tiers that offer service accounts, a service account can be created in place of a user. Those GitLab rights do not cover the Claude side. Saving the connector in Claude Tag is open to someone in the Claude organization who holds the **Claude Tag Admin** permission or the **Owner** role.